**Which server tools are batch-compatible? Only web search?**

I've got a folder of data files and want Claude to run analysis code on each, overnight. I'd heard batching was limited to simple prompts.

All of Claude's server tools, meaning the tools the API executes itself, support batch processing, and running analysis code over many files is one of the common batch workloads. Others include enriching a dataset with information from the web and checking a large set of documents against current sources.

Inside a batch, the server-side agentic loop that makes the tool calls works as it does for synchronous requests. The difference is a higher limit on iterations per turn. A request that reaches the limit ends with `stop_reason: "pause_turn"`, and you can continue it with a follow-up request containing the returned content.